Nonprofit staff looking for Claude resources that match their area of work can browse by function on Claude Academy. There are groups for fundraising and development, for programs and volunteers, for measurement and evaluation, for finance, strategy and governance, and for communications and marketing. Connecting nonprofit tools is covered as well. All of these groupings belong to the Claude for nonprofits collection.